**A nightly run that waits for approval**

Ingrid, an operations engineer, scheduled a nightly task in Claude Desktop on third-party (3P) that checks a status page on the private network. She added the page under **Allowed sites**, yet each morning she finds a question from Claude waiting.

The built-in browser asks before each action on a private network site, and a scheduled task's run drops most of the usual exceptions, including **Allowed sites**. Only the exception for a Code session in bypass permissions mode applies. It applies only after the user starts the run with **Run now**, sends it a message, or answers any of its prompts.

That exception keeps its own conditions: Claude Desktop 19.28495.1 or later, a Code session on the device, and a private IPv4 address, single-label name, or local ending such as `.internal`. It doesn't count where `mcpPersistentAlwaysAllowEnabled` is `false`.